Filters on `GET /v1/organizations/plugins` (Plugins API, Claude Enterprise only) narrow the list, and a plugin must satisfy all of them, since they combine with AND. `owner_type` takes `organization` or `user`. `owner_user_id` takes an ID prefixed `user_` and finds that member's plugins, including after the member leaves the organization. `marketplace_id` selects one marketplace. `created_at[gte]`, `created_at[gt]`, `created_at[lte]`, and `created_at[lt]` take RFC 3339 timestamps. If `marketplace_id` or `owner_user_id` matches nothing in the organization, the response is an empty page and no error is raised.